**`strict` is one of several optional tool properties**

`strict` is an optional property that any single tool definition in the Claude API can carry. It belongs to a group that also includes `defer_loading`, `allowed_callers` and `cache_control`; these four are examples from the set, which may hold more. They are additions to the core fields of a user-defined tool, namely `name`, `description` and `input_schema`. A client toolset, the nameless entry used for computer use and browser use, has its own placement rules for such properties.